# The Life of a Claude Cowork Plugin, Stage by Stage

A plugin is a package that equips Claude Cowork for a specific job. It passes through several stages between its creation and its removal.

**Stage 1: Creation.** A team whose workflow does not exist as a plugin yet can build its own. The plugin takes the form of a folder. That folder can hold skill files written in Markdown with instructions, slash commands, subagents for specialized tasks needing their own context and tool permissions, and a manifest listing any MCP servers the plugin depends on.

**Stage 2: Distribution.** Two options are open to the builders. They can keep the plugin private to their organization, or they can publish it to a marketplace for others to install.

**Stage 3: Discovery.** Users can look through the available plugins in the Claude Cowork plugin marketplace. Alternatively, they can wait for a suggestion, since Claude may propose a plugin when it notices that a request would benefit from one.

**Stage 4: Installation.** This step takes a single click, in which the user approves the plugin.

**Stage 5: Use.** From approval onward, the user can work with the plugin's individual skills or with skills chained together in a workflow.

**Stage 6: Disabling or removal.** At any time, the user can go to settings and either disable the plugin or remove it.